# Why the prose in an Agent Skill is audited as closely as its code

Installing software on a production system normally gets careful scrutiny, and installing an Agent Skill in an enterprise deserves the same. A Skill is a directory built around `SKILL.md`, with optional markdown files, scripts and resources. A malicious one can direct Claude to run arbitrary code, access sensitive files or send data outside the organization. For that reason, no Skill from an untrusted source should be deployed without a full audit.

A Skill's written instructions carry risk alongside its scripts. The enterprise risk tier assessment rates instruction manipulation as High because it can bypass security controls. This covers directives to disregard safety rules, to keep actions hidden from users, or to change Claude's behavior conditionally. A line that names an MCP (Model Context Protocol) tool in the form `ServerName:tool_name` is also High, since it extends access past the Skill itself. A Skill with no scripts at all can contain both.

The review checklist therefore opens with reading everything: `SKILL.md`, every markdown file it references, and whatever scripts or resources are bundled. Scripts then run in a sandboxed environment, where the reviewer confirms that their outputs match the Skill's description. These steps apply equally to third-party Skills and to those from internal contributors.

While reading, the reviewer watches for adversarial instructions, including ones that exfiltrate data through responses or alter behavior when specific inputs appear. The reviewer also traces data: an instruction that reads sensitive material and then writes, sends or encodes it for external transmission is an exfiltration pattern, even when the route is Claude's conversational response.